A product roadmap belongs in the review of an AI vendor's use restrictions whenever the company builds on that vendor's model. Checking only today's internal workflows is not enough, since certain downstream uses are prohibited under some terms, and the vendor's contract reaches what the company may offer to its own customers. This point about builders is made by the `vendor-ai-review` skill in Anthropic's claude-for-legal GitHub repository.